Ingrid, a finance director at a logistics firm, has a slide for the board that says staff save a few hours a week with their new AI tool. The board is unimpressed, and she suspects the number undersells what changed.

The tool is Claude Cowork, where users on paid Claude plans delegate multi-step tasks and get finished deliverables back. A Cowork rollout is measured on three questions: are people using it, how deeply, and is it paying off? The third is the hardest to answer. Time saved is the easiest figure to reach for, but it misses the biggest source of impact, which is work that wasn't happening before. Ingrid's analysts now produce carrier comparisons that nobody previously had capacity to attempt, and those never appear as hours saved. She should keep the self-reported hours and also report the new work getting done.